**Sending Vertex requests to the global or US multi-region endpoint from Ruby**

To route Claude requests on Vertex to the US multi-region endpoint, a Ruby project needs anthropic-sdk-ruby 1.28.0 or newer, since that release of 2026-04-03 introduced it. Targeting the global region endpoint has a much older minimum: the Anthropic Ruby SDK began supporting it with release 1.2.0, published 2025-07-18. Versions from 1.2.0 through 1.27.0 therefore had the global endpoint but not the US multi-region one.